`messageBatches.cancel` is the Google Cloud IAM permission for `POST /v1/messages/batches/{message_batch_id}/cancel` on Claude Models on Google Cloud (Anthropic managed). It is separate from `messageBatches.delete`, which authorizes `DELETE /v1/messages/batches/{message_batch_id}`, and from `messageBatches.create`, which authorizes `POST /v1/messages/batches`. All three come with `roles/claude.user` and `roles/claude.admin`. None of them is included in `roles/claude.viewer`.